**We've decided against claiming our domain in Claude Enterprise. What happens to the personal accounts people already made with work emails, and can we skip the restricted organization creation setting?**

Don't skip it. Domain claiming is the optional step that moves personal accounts on your verified domain into your organization. If you leave it off, those existing personal accounts simply stay outside your Claude Enterprise organization.

Restricted organization creation does something useful independently of claiming: it still stops new ones on your domain, even when the domain is unclaimed. For that reason, administrators should turn the setting on whichever way they decide about claiming. It is also one of the requirements for claiming, should you choose to claim the domain.